SBOM/AIBOM is one of five scanning types supported by the Snyk Security plugin in the Claude marketplace. SBOM refers to a Software Bill of Materials and AIBOM to an AI Bill of Materials. The plugin's listing describes the capability as "Generate and test Software/AI Bills of Materials", so it covers both producing these bills of materials and testing them.